**Q: I support developers who run Claude Code through three different clouds, and each group sends me a different "credentials" error. Is there a common cause?**

Usually, yes. Once Claude Code is configured to use a cloud provider, each provider words the failure its own way:

- Amazon Bedrock: `Could not load credentials from any providers`
- Google Cloud's Agent Platform: `Could not load the default credentials`
- Microsoft Foundry: `ChainedTokenCredential authentication failed`

All three most likely mean that the provider's command-line tool isn't authenticated in the current shell. Have each developer check from that shell: `aws sts get-caller-identity` on Amazon Bedrock, `gcloud auth application-default login` on Agent Platform (after confirming `ANTHROPIC_VERTEX_PROJECT_ID` and `CLOUD_ML_REGION` are set), and `az login` or a set `ANTHROPIC_FOUNDRY_API_KEY` on Microsoft Foundry.